Priya runs operations at a logistics firm on Claude's Team plan. A dispatcher tells her that the routing plugin started behaving differently last week, and she wants to learn who changed it and whether the change came from GitHub or from a manual upload.

She can find this on the plugin's own page in Claude's **Organization settings**. As an Owner, she opens the **Inventory** tab of **Plugins & skills** (or the **Plugins** page, if her settings show a Library group) and selects the plugin's row. For an item that a Team or Enterprise organization uploaded or syncs from a repository, this page shows the item's availability and any group settings, what the item connects to, and its versions. Each version lists its date, who added it, and how it arrived, such as a GitHub push or an upload.